Images sent to Claude consume tokens, and the amount follows from width and height. To estimate it, divide the width by 28 and round up, do the same for the height, and multiply the two results. A 560 × 280 pixel image works out to 20 × 10 = 200 tokens. The Claude Academy course on Claude with Google Cloud's Vertex AI writes this dimension-based token count as `tokens = ⌈width / 28⌉ × ⌈height / 28⌉`.